**Q: Where do investment firms usually start with agents in the middle office?**

With reconciliation. Anthropic's guide "The AI Investment Firm" calls it the usual place to start when bringing agents into middle-office operations. Reconciliation here means matching positions, trades and cash in files from outside parties such as prime brokers, administrators, exchanges and custodians, then investigating the breaks, meaning the items that don't match. The guide lists other operations uses too, including shared-inbox triage, checking reports and confirms against the firm's records, and a brief before market open, but it names reconciliation as the typical first step.